**Q: I'm writing my first Claude Code plugin and want users to be able to configure it. I figured the settings file goes inside the plugin's own folder. Am I right?**

Not in the pattern documented by the plugin-settings skill from the plugin-dev toolkit (anthropics/claude-plugins-official). There, the file belongs to the project: it lives at `.claude/plugin-name.local.md` under the project root.

```
project-root/
└── .claude/
    └── plugin-name.local.md
```

Replace `plugin-name` with your plugin's exact name, so a plugin called `my-plugin` uses `.claude/my-plugin.local.md`. The file stores per-project configuration and state as YAML frontmatter plus a markdown body. The skill advises against using a directory other than `.claude/`, and against dropping `.local` from the suffix, since a plain `.md` file might be committed.